**The one artifact cached when Claude follows a schema**

A JSON schema sent to Claude's `/v1/messages` endpoint can remain cached until as much as 24 hours have passed since it was last used. The prompts and Claude's outputs around it are not stored. Schema definitions must never contain protected health information (PHI), even though the feature is HIPAA eligible. The cached schema is also why its rating under Legacy zero data retention and Enterprise Frontier Safeguards ZDR (beta) reads "Yes (qualified)". These terms apply to structured outputs and to strict tool use (`strict: true` on tools).